Before going on leave, the platform engineer at a ferry-booking service writes handover notes. For each credential that manages the company's Claude Console organization, she wants to record two things: whose it is and what sort of lifespan it has.

The two credentials give different answers. A Console Admin API key is a stored secret. Its owner is the organization, not any person, so her notes shouldn't list it as hers even though she clicked the button that made it. Its key expiration was selected at creation.

A token with the `org:admin` scope is short-lived, and it acts as someone: either a person or a service account. For the token, her notes should name the identity it acts as.

Reach doesn't separate them, because both credentials manage the whole organization.